# Review of a rollout plan: Claude Models on Google Cloud (Anthropic managed) through the Enterprise Admin Console

A colleague drafted four assumptions for moving Claude Desktop on 3P to this provider. Each needs correcting.

**"Devices on 19.9903.0 are ready for in-app Google sign-in."** That version is the minimum for the provider, but in-app Google sign-in requires Claude Desktop 19.28495.1 or later on every device. The plan also needs a firewall step that allows the hosts on the **Google Cloud (Anthropic managed)** tab under Inference provider hosts.

**"We'll save the connection in the console and test afterwards."** The test comes first. Set up the authentication method, then test the connection in the app on a device that the console doesn't manage.

**"Our other console-managed products will pick up the new provider."** They won't. Claude Code outside Claude Desktop ignores this connection and relies on the provider and credentials that the computer sets. If the computer sets no provider, it doesn't start. The Claude for Microsoft 365 add-in can't connect through the connection at all. Check for both products before saving.

**"With `autoModeEnabled` set to `false`, the provider reviews no commands."** In Claude Desktop 19.39161.1 or later, a Claude tab session in **Manual** mode asks the inference provider to review Claude's shell commands and the sub-agents it starts, even with that value `false`. Scheduled task runs and chats with advanced file analysis on are covered too, and no Claude Desktop setting disables the review. The plan should state that each request of such a session describes the session, including details such as folder paths and a user name, and that the provider is operated by Anthropic, which receives users' conversations.